Lucía, a data engineer contributing a helper to Anthropic's Python SDK, needs a small record to carry a few fields between internal functions. Some of the incoming values have not been checked yet, so she is also thinking of writing a looser duplicate of an existing model to hold them.

The CLAUDE.md file in anthropics/anthropic-sdk-python rules out both of her first instincts. Structured data is a `BaseModel` from `anthropic._models` everywhere, and that includes internal-only records. The `@dataclass` decorator is not used, even for something users never see.

For the unchecked values, the guide points to `BaseModel.construct()`. Because `construct()` skips validation, it can hold unvalidated data in the existing model, and a lenient copy of that model is unnecessary. Lucía defines her record as a `BaseModel` and calls `construct()` where the data has not been validated.